The session has ended, and Farid, a computer science student, is unsure whether the agent finished the job of getting its fix merged. He wants one place to check.

Farid ran `CMA_orchestrate_issue_to_pr.py`, the Claude Managed Agents cookbook from the anthropics/claude-cookbooks repository that drives an issue to a merged pull request in a mock maintainer workflow. The `gh-mock` bash script fakes the relevant `gh` subcommands, with state persisting in `.gh-state/`. The file to open is `.gh-state/pr_101.json`.

A healthy run ends with that file showing three things: `state: merged`, `ci/test: pass`, and an `APPROVED` review. If one is absent, Farid can consider the two recovery points planted in the workflow. An incomplete first fix fails CI with a pytest traceback, and the mock reviewer-bot blocks the merge if the `slugify()` function is missing a docstring.